**`click(coordinate=None)`: two paths in one Python handler**

`click(coordinate=None)` is a sample Python handler for `left_click` in Claude Platform's computer use toolset, `computer_toolset_20260801`. Its parameter defaults to `None` because `coordinate` is optional on that member. With `None`, the click happens wherever the cursor currently is. With a value, the pair is unpacked into `x` and `y`.

```python
def click(coordinate=None):
    if coordinate is None:
        return "clicked at current cursor"
    x, y = coordinate
    return f"clicked at ({x}, {y})"
```

The sample only returns text, so a real handler also performs the click.